**`BetaManagedAgentsBedrockSessionListItemAgent`**

`BetaManagedAgentsBedrockSessionListItemAgent` represents the agent of a `session` in the list of sessions in the beta Claude Managed Agents API for Amazon Bedrock. It has two fields only. `id` is a string, the unique identifier of the agent. `version` is a number in int32 format, the version of the agent the session was created from.

```
id: string
version: number  (format: int32)
```